`option.WithResponseInto()` is the Go SDK's raw-response accessor, and it is how Go code gets the request ID of a successful Claude API call. C# (`WithRawResponse`), Java (`.withRawResponse()`) and PHP (`->raw`) likewise go through raw-response accessors. Three SDKs skip that step by exposing the ID on top-level response objects: Python and TypeScript as `_request_id`, Rust as `request_id()`. Ruby differs from all of them, using middleware for the request ID and for every other response header.